Personal accounts that already exist on a company's domain remain outside its Claude Enterprise organization if the company skips domain claiming, the optional step that would migrate them in. New accounts of that kind can still be stopped without claiming. The setting that stops them is restricted organization creation, and for that reason it should be enabled in both cases, with the domain claimed or left unclaimed.